**Self-check quiz: Claude API server tools, with answers**

**1. Name the mechanics that tools executed on Anthropic's servers have in common.**
There are five: domain filtering, eligibility for Zero Data Retention (ZDR), `pause_turn` continuation, mixed server and client tool turns, and the `server_tool_use` block that records each call.

**2. A Python request to `claude-opus-5-6` with web search returns `pause_turn`, meaning that the API paused its server-side loop on a long turn. Write the continuation.**

```python
if response.stop_reason == "pause_turn":
    messages = [
        {"role": "user", "content": "Find recent work on coral reef restoration"},
        {"role": "assistant", "content": response.content},
    ]
    continuation = client.messages.create(
        model="claude-opus-5-6",
        max_tokens=4096,
        messages=messages,
        tools=[{"type": "web_search_20250305", "name": "web_search", "max_uses": 10}],
    )
```

The user message repeats the original one, and the tools match the first request.

**3. What differs if the request enables Resumable Messages?**
With that beta feature enabled, the paused response is continued with its resumption token. Enabling the feature on a continuation that has no token can produce a 400 error.

**4. A client `tool_use` block has a `caller` field naming a `code_execution` block. Who made the call?**
Code running inside the `code_execution` tool made it, not Claude directly. This is programmatic tool calling. The code is already under way and paused, so your `tool_result` blocks, sent with the `id` from the response's `container` field, resume it. They do not start a deferred tool.

**5. In that case, you returned results, and the `code_execution` result block is still absent. Why?**
It is delivered only when the code completes. Several rounds of `tool_result` blocks may come first.